**Q: One of our Claude Enterprise members asked for a higher spend limit and it got approved automatically. Is that new limit permanent, or does it go back at some point?**

It goes back unless someone changes it first. When a member's spend-limit increase request is approved automatically, an automatic raise is set on their per-user limit. In the organization API this appears as a `SpendLimitAutoRaise` object in the limit's `auto_raise` field.

The raise has an `expires_at` value, and Anthropic reverts the limit some time after that point, so the revert should not be expected at that exact moment. The exception is when the limit is set to a different amount before the revert happens. In that case Anthropic does not revert it.